A fitness-plan app saves the token for an unfinished Claude turn in a short, fixed-length database column. Every later attempt to continue the plan gets a 400 whose `error.details.error_code` is `resumption_token_invalid`.

For Resumable Messages, the Claude Platform beta that uses the header `resumption-2026-10-08`, this code means one of two things: the resumption token is malformed, or it wasn't issued by Anthropic. A token clipped by a narrow column is no longer the value that the response delivered.

The fix is to send the token unchanged, so the developer widens the column and stores the value exactly as received. An expired token produces a different code, `resumption_token_unusable`. With either error, the API does not restart the turn.